**Finding out which commands a Claude Code session offers**

A Claude Code session can offer commands from more than one origin. Some are built in, some are skills that ship bundled or that you wrote yourself, and others come from plugins or from MCP servers. To browse them together, type a forward slash at the prompt, which brings up the `/` menu. Keep typing letters after the `/` to narrow what it shows.